Arjun leads a small consultancy with colleagues in two countries. He enjoys having an agent that sends him a morning brief and messages him when something needs attention, and he tells a coworker abroad to start using it too. She has a Claude account but isn't sure she's eligible.

The product is Claude Duet (research preview), a proactive agent that runs on your Claude account as a separate app from the Claude app. During the research preview, eligibility depends on two things: your plan and your country. Arjun's access therefore doesn't show whether his coworker qualifies.

She should check the help center, which lists who can get access. Anyone who doesn't have access yet can join the waitlist. When her turn comes, she opens the invitation email on her phone, follows the setup steps for iPhone or Android, and signs in with her existing Claude account.